**How much AI training do TAMKO employees get?**

The amount depends on what the employee does with it. At TAMKO Building Products, the roofing shingle maker, CEO David Humphreys said training runs from two hours for the basics up to about 40 hours for people who build with Claude Code. TAMKO also keeps two recurring sessions going. Lunch and learns take place every two weeks, and the company's most advanced users have a session of their own once a month.